Amara is sharing an example script with a study group. Each member has their own user and project settings on their machine, and she wants the script to depend only on what is written in the file. Her draft instructions ask everyone to move their configuration aside before running it.

One option in the Python Claude Agent SDK removes that step. Passing `setting_sources=[]` in `ClaudeAgentOptions`, the object that configures a `query()` call, makes the run self-contained: it does not load user or project settings.

```python
from claude_agent_sdk import ClaudeAgentOptions, query

opts = ClaudeAgentOptions(
    model="claude-haiku-5-5",
    max_turns=1,
    setting_sources=[],  # don't load user/project settings
)

async def main():
    async for msg in query(prompt="Write a haiku about merge conflicts.", options=opts):
        print(msg)
```

Amara adds that line and deletes the paragraph about moving files from her instructions.